**New to MCP here. If I attach servers whose tools Claude never calls, do those tools cost me anything?**

They do. A tool definition attached to a Claude API request counts as input on every turn, whether or not Claude calls that tool. MCP servers make this grow quickly, since connecting a few of them can put hundreds of definitions on each request.

The fix is tool search with deferred loading. Mark the extra tools `defer_loading` and put them behind tool search, so that a definition is loaded only when it's needed. Leave your 3 to 5 most used tools loaded normally, which lets Claude call those without a search.